# Decision guide: which Claude for Healthcare skill fits a payer's task?

Anthropic's Claude for Healthcare plugin (repository `anthropics/healthcare`) labels each skill with an intended audience. Four skills list payers, the organizations that pay for care. The material you are starting from points to the right one.

**If you have a prior authorization request to review,** use `prior-auth`. It reviews such requests with clinical documentation synthesis, and it is meant for providers as well as payers.

**If you have a clinical note and need diagnosis codes,** use `icd10-cm`. Working through the ICD-10 connector, this skill turns notes into claim-ready ICD-10-CM diagnosis codes. Its audience is also payers and providers.

**If you have a question that spans many contracts,** use `contracts`. It answers questions across a corpus of contract documents and supplies verified citations. Payers and providers share this skill too.

**If you are looking for fraud, waste and abuse (FWA),** use `fraud-detection`. Of the four, it is the only one listed for payers alone. It combines three parts: a deterministic sweep with 22 detectors, adjudication by a large language model (LLM), and investigator packets.

**Whichever skill you choose,** the same limit applies. The plugin's README marks everything in it as experimental and under active development, offered as-is for evaluation against test or sandbox systems. The plugin is not a medical device and has not been validated for clinical use. The README says that it should not drive coverage decisions or patient-care decisions without qualified human review, a condition that bears directly on prior authorization review.